Local search depends on location pages that exist and differ from one another, so a crawl for search and AI visibility has to pull them in. The same crawl collects the homepage, every service or category page, the contact and about pages, and recent posts from a blog or resources area. It also requests `/llms.txt`, `/sitemap.xml` to see whether pages can be discovered, and `/robots.txt` for crawler rules, AI crawlers among them. This fetch list, and the reasoning about local search, belong to the seo-ai-visibility audit checklist in Anthropic's Small Business plugin.